**Lecture notes: progressive disclosure and the PowerPoint Skill**

Progressive disclosure describes how Claude takes in an Agent Skill in stages. An Agent Skill extends Claude with specialized expertise, and the pre-built PowerPoint Skill in the Claude API is a convenient case to study.

At the first level, Claude has each Skill's metadata, meaning its name and description. That is enough to know which Skills are available without loading their full instructions.

The second level begins when a task calls for a Skill. Consider a Messages API request to `claude-opus-5-6` that enables the code execution tool and places this entry in `container.skills`:

```python
{"type": "anthropic", "skill_id": "pptx", "version": "latest"}
```

In words, the entry asks for the Anthropic-managed Skill identified as `pptx`, in its most recently published version. If the user message asks for a presentation, Claude matches the task to the PowerPoint Skill automatically, loads the Skill's full instructions, and runs its code to build the slides.

The result is a file. It is created in the code execution container and saved there, and the response includes a reference to it with a file ID.

For the developer, the whole exercise therefore has three parts:

1. Send the request, naming the Skill in `container.skills` and enabling code execution in `tools`.
2. Read the file ID from the response.
3. Download the file through the Files API, using that ID.

Matching, loading and running all happen during part one. Parts two and three are code that the application writes.

*Discussion question.* At which level do the Skill's full instructions load, and what prompts it? They load at the second level, once Claude determines that the Skill is relevant to the task.